**Reading the plan state after plan mode ends**

Once a session leaves plan mode, an application on the TypeScript Agent SDK can read the plan state from the output of the `ExitPlanMode` tool. The `plan` value may be `null` instead of a string, so it needs a check before use. Apart from `plan`, only `isAgent` is required by the `ExitPlanModeOutput` type. The fields `filePath`, `hasTaskTool`, `planWasEdited`, `awaitingLeaderApproval` and `requestId` can each be absent.

```typescript
function printPlan(output: ExitPlanModeOutput) {
  if (output.plan !== null) console.log(output.plan);
}
```